**What to pull out of an incoming cease-and-desist letter**

Triage begins with basic facts: who sent the letter and to whom, how and when it arrived, which right it asserts, what conduct it alleges, its legal basis, what it demands and by what deadline if any, and what it threatens. Tone is recorded too, as firm, soft or scorched-earth, with a signature by counsel usually indicating a serious sender. Claude is given this extraction list as step 1 of `/ip-legal:cease-desist --receive`, the receive mode of the cease-desist skill in Anthropic's claude-for-legal repository.